`onCloudRecordingStatus`, `onUserRecordingConsent` and `onHostAskUnmute` make up the recording group of `IZoomVideoSDKDelegate`, the C++ event interface of the Zoom Video SDK for Windows. The first receives a `RecordingStatus` and an `IZoomVideoSDKRecordingConsentHandler*`, the second receives an `IZoomVideoSDKUser*`, and the third takes no arguments. That grouping and these signatures come from the Windows API reference in the partner-built Zoom plugin of Anthropic's knowledge-work-plugins repository.

```cpp
virtual void onCloudRecordingStatus(RecordingStatus status,
                                   IZoomVideoSDKRecordingConsentHandler* pHandler) = 0;
virtual void onUserRecordingConsent(IZoomVideoSDKUser* pUser) = 0;
virtual void onHostAskUnmute() = 0;
```